**Q: I assumed Claude's bioRxiv connector was only for basic biology. I work in clinical research, so is it useless to me?**

The name understates its reach. Claude's bioRxiv connector accesses two preprint servers, bioRxiv and medRxiv, and both are operated by openRxiv. medRxiv is the one that matches your work, since it specializes in clinical and health research. bioRxiv handles basic research across more than 25 life science disciplines and hosts over 310,000 preprints. A clinical researcher could ask Claude, for example, "Search medRxiv for recent COVID-19 clinical trial preprints from the past week." On both servers the manuscripts are preprints, shared without peer review.